On Claude Managed Agents, a 429 caused by the monthly spend cap carries no error code to separate it from a 429 caused by a rate limit. Both have the type `rate_limit_error`, and the sole difference is the `message` text, which should not be matched in code. Limiting retries after a 429 is the safeguard, since a spend-cap failure continues until access resumes. The Messages API is different: its spend-cap response includes `"details": { "error_code": "enforced_spend_limit_reached" }`.